**Okay, GoodMem is installed and my credentials are configured, but I'm staring at an empty chat. What sort of thing do I actually type?**

The GoodMem plugin's listing in the Claude plugin marketplace suggests four prompts to try. To set up an embedder, type "Create an embedder using OpenAI text-embedding-3-small". To store a document, try "Create a memory space called 'project-docs' and ingest this file". For semantic search, use "Search my memories for authentication error handling". To get code, ask "Write a Python RAG pipeline using the GoodMem SDK". The first three are direct operations that Claude performs through GoodMem's MCP tools, and the fourth has Claude generate Python with the SDK.